**Q: Did TRY staff build their own AI agents with Claude? I heard they ended up with so many that keeping track became an issue.**

Yes, and TRY's CCO said as much. According to Anthropic's case study on the Norwegian communications group's use of Claude Enterprise, employees created numerous specialized internal AI agents for creative, strategic and operational functions. Kaare Øystein Trædal, CCO at TRY, said: “So many agents have been created across the company that we need to group them or implement a naming convention so people can orient themselves towards the right ones.” He described grouping or naming as something TRY needed to do, and did not say it had been done.